**Claude says it saved a chart during code execution. Where in the response is the handle for that file?**

Look inside the tool result. When Claude saves files to its output directory (`$OUTPUT_DIR`) with the Claude API code execution tool, each file's ID is listed there. Walk through `response.content`, keep blocks of type `bash_code_execution_tool_result`, confirm the inner content has type `bash_code_execution_result`, and read `file_id` from every entry in its `content` list. In the Python SDK:

```python
def extract_file_ids(response: Message) -> list[str]:
    file_ids: list[str] = []
    for item in response.content:
        if item.type == "bash_code_execution_tool_result":
            content_item = item.content
            if content_item.type == "bash_code_execution_result":
                for output_block in content_item.content:
                    file_ids.append(output_block.file_id)
    return file_ids
```

Each ID can then be used to download the file through the Files API.